Dynamic workflows divides the labor between you and the agent in Claude Managed Agents (beta). Your part is a description of the work. The agent that the session runs, which is the agent on the primary thread, writes a workflow for it: a program that runs other agents, collects what each returns, and combines the results. With such a program the agent can take on a task too large for one conversation, for example a review of hundreds of documents.